**Maintaining plugins and skills in Claude Code**

Plugins are installed from marketplaces and managed with the `/plugin` command. A skill is defined in a `SKILL.md` file, which has YAML frontmatter at the top and a body below it. Three releases in June 2026 reduced the upkeep for both.

The first group of changes concerned seeing what is installed. Claude Code 2.1.186 (June 22, 2026) gave the `/plugin` Installed tab a "Skills" section. One day later, 2.1.187 (June 23, 2026) made `/plugin` surface plugins that had not been used recently, so that they could be cleaned up.

Renaming came next. A marketplace can carry a `renames` map, and 2.1.193 (June 25, 2026) began following these maps automatically, updating the user's settings to the plugin's new name.

Skill authors received two allowances in 2.1.186. The frontmatter keys `display-name`, `default-enabled`, `fallback` and `metadata.*` started to accept three naming styles: kebab-case, snake_case and camelCase. The other allowance covered broken files. A `SKILL.md` with malformed YAML frontmatter had previously failed silently; after the change, its body loaded with empty metadata. An author whose skill loads without its metadata should therefore inspect the YAML for errors.

The same two early releases added keyboard aids to other commands. In 2.1.186, pressing `f` in the `/workflows` agent detail view began filtering by status. In 2.1.187, `/btw` gained ←/→ arrow navigation for stepping through earlier answers.